A TypeScript agent that audits a museum shop's product catalogue has long kept its conversations short with a setting that made the SDK condense history on the client. The team is moving to an SDK release that sends API version `2026-10-21`, and the setting is missing there.

The old client-side compaction option of the Claude SDK tool runner (beta) is gone from the TypeScript and Ruby releases that send API version `2026-10-21`, and from Python 1.0.0. Code that used it has to move to one of two replacements.

Server-side compaction uses the beta `compact-2026-01-12` with a `compact_20260112` edit in `context_management`. On-demand compaction lets the code pick the moment with `compactBeforeNextTurn()` (`@anthropic-ai/sdk` 0.127.0 and later) or `compact_before_next_turn()` (`anthropic` 1.7.0 and later). It needs the beta `compact-2026-09-04`, and the Availability section of the compaction-on-demand docs page names its models and platforms.